`/doctor prompt-audit` is a Claude Code command that was added in version 2.1.283 on September 25, 2026. It audits your CLAUDE.md files, skills, agents and commands, looking for prompting patterns that were written for older models. The same audit is also available under a second name, so either line below starts it:

```
/doctor prompt-audit
/checkup prompt-audit
```